At a print shop, the production manager has written a program that notices when a large order is finished. He wants it to drop a line into the staff's Zoom chat, but he doesn't know which address to call or which HTTP method to use.

The team-chat skill of the Zoom plugin, a partner-built Claude plugin in the anthropics/knowledge-work-plugins repository on GitHub, answers both questions. According to that skill, a message goes through the Zoom Team Chat API with this request:

```
POST https://api.zoom.us/v2/chat/users/me/messages
```

The method is `POST`, and the path is `/v2/chat/users/me/messages` on `api.zoom.us`. With the Team Chat API, messages are sent as the authenticated user, so the order notice goes out as whichever user is authenticated. The skill pairs this endpoint with a JSON payload holding `message` and `to_channel`, and it names `chat_message:write` as the scope.